Seventy-two hours is the point at which an admin should stop waiting on a store deployment. If that much time has passed since Claude for Outlook was deployed from the store and people still do not see the add-in, switch methods. The alternative is installation from the manifest file, uploaded under Integrated apps in the Microsoft 365 Admin Center.